**Q: My `ant` login worked fine, I use it every day, and this morning it fails authentication. Doesn't regular use keep it alive?**

Regular use doesn't extend it. The refresh tokens stored in a profile by `ant auth login`, the browser login of Anthropic's `ant` CLI for the Claude API, eventually hard-expire. Their lifetime doesn't slide forward with use, so an active profile reaches expiry too.

When a profile that used to work starts failing authentication, log in again before debugging anything else:

```sh
ant auth login --profile <name>
```

On a remote host with no browser, add `--no-browser`. The CLI prints the authorize URL and accepts the code back in the terminal.